# What AKS supplies and what you write: Entra Workload Identity for Claude API pods

Entra Workload Identity is the Microsoft Entra path for pods on Azure Kubernetes Service (AKS) that use Workload Identity Federation with the Claude API. It federates a Kubernetes service account with a user-assigned managed identity. The work divides into parts that the platform handles and parts that the operator declares.

**Supplied by the platform**

- The `azure-workload-identity` mutating webhook arrives when workload identity is enabled. Deploy it by hand only on a cluster that is not AKS.
- The webhook injects `AZURE_FEDERATED_TOKEN_FILE`, `AZURE_CLIENT_ID` and `AZURE_TENANT_ID` into qualifying pods.
- Kubernetes projects a service account token signed by the cluster's OpenID Connect (OIDC) issuer. Entra is not its issuer, which is why the pod needs two hops: first to Entra, then to Anthropic.

**Declared by the operator**

The cluster features are enabled, and the issuer URL captured, with these commands:

```bash
az aks update --resource-group <RESOURCE_GROUP> --name <CLUSTER_NAME> \
  --enable-oidc-issuer --enable-workload-identity
AKS_OIDC_ISSUER=$(az aks show --resource-group <RESOURCE_GROUP> --name <CLUSTER_NAME> \
  --query oidcIssuerProfile.issuerUrl -o tsv)
```

A pod qualifies for injection through two manifests. The `ServiceAccount`, such as `claude-inference` in namespace `inference`, carries the annotation `azure.workload.identity/client-id: <IDENTITY_CLIENT_ID>`. The `Pod` carries the label `azure.workload.identity/use: "true"` and sets `serviceAccountName: claude-inference`.

A federated credential then tells the managed identity which tokens to trust:

```bash
az identity federated-credential create --resource-group <RESOURCE_GROUP> \
  --identity-name claude-inference-identity --name claude-inference-aks \
  --issuer "$AKS_OIDC_ISSUER" \
  --subject system:serviceaccount:inference:claude-inference \
  --audience api://AzureADTokenExchange
```

That trust extends to the cluster's issuer for one specific service account. The last two segments of `--subject` are the namespace and the name from the `ServiceAccount` manifest.